**Q: I've been handed a ticket that says "connect Claude to the SIEM." What should I decide before writing code?**

The Claude Compliance API is the feature for this: security, legal, and compliance teams use it to feed events into downstream tooling such as a SIEM (security information and event management system). Designing the integration involves three decisions:

1. Which pattern you'll use to consume the feed.
2. How you'll plan correlation in the SIEM.
3. What your retention approach will be.

Changes on the Security posture page can go into your SIEM and other security tools through the Compliance API too, so consider whether they're in scope. When sizing the job, remember that all `/v1/compliance/*` endpoints share 600 requests per minute for each parent organization, or for each standalone Claude Console organization.